**Q: Weekly digest agent on Claude Managed Agents. What sends the opening event when nobody is around to start the run?**

A deployment does. For scheduled work, call `deployments.create()` and pass two things: a `schedule`, which says when the job fires, and `initial_events`, the events that each new session starts with. Every time the schedule fires, the deployment creates the session autonomously. A session is a single run of your agent in its environment.

This replaces the per-session kickoff entirely. Your code doesn't send `user.message` or `user.define_outcome` to each weekly session, because the firing already creates the session and the opening events were supplied when you created the deployment.